**What "Usage limit reached · wrapping up" means**

A subscriber may see "Usage limit reached · wrapping up" in Claude Code when their five-hour session limit runs out in the middle of a response. Claude Code is then continuing for a short while so the current step gets completed. This behavior is called the wrap-up allowance. It is small and capped, and what it consumes is counted against the weekly limit. Messages sent after the limit has been hit don't qualify; only the response already underway does. Because the rollout is gradual, some accounts may not have it yet.